One team maintains two products: a chat widget that calls the Messages API, and a data-cleanup agent built on Managed Agents. The widget's refusal handler resends to another model at a reduced price, and a developer plans to copy that handler into the agent.

The copy won't carry over. The widget relies on fallback credit, a beta Claude Platform feature in which a refusal returns a token and a retry that sends it is billed as if the conversation had begun on the fallback model. Only the Messages API offers it.

Keep the widget as it is, with `fallback-credit-2026-07-01` on both requests and the token passed as `fallback_credit_token`. For the Managed Agents product, treat the refused turn separately, following Claude Platform's refusals and fallback guidance, without building around this token.